**Experienced user asks:** Building a cost model for Claude Haiku 5.5 with prompt caching. I have the short-prompt numbers. Do cache prices stay put once a prompt passes 100,000 tokens?

**Answer:** They rise fivefold. Prompt caching on Claude Haiku 5.5 bills for writing content into the cache (with a 5-minute or a 1-hour option) and for reading it back, and every one of those prices has two tiers. Per million tokens (MTok):

| Operation | Prompt up to 100,000 tokens | Prompt over 100,000 tokens |
| :--- | :--- | :--- |
| 5-minute cache write | $0.125 | $0.625 |
| 1-hour cache write | $0.20 | $1 |
| Cache read | $0.01 | $0.05 |

These figures are specific to Claude Haiku 5.5; cache read pricing differs by model.